Background work from dynamic workflows (beta) sometimes has to be stopped on a self-hosted Claude Managed Agents server, and an ended run never resumes. The job takes two steps: look up the session and run IDs of the open runs, then end either one run or all runs of a session. Both steps use `cma-server sched -config /etc/cma-server/config.yaml`. Append `runs` for the lookup, then replace it with `end-run <session-id> <run-id>` or `end-run <session-id> --all`.